**Is it safe to record `v1beta1` as the stored version yet?**

Kubernetes gives no answer to this during the self-hosted Claude Managed Agents move to Agent Sandbox `v1beta1` on GKE, so the operator has to read the output of the loop that applies this empty patch to each object:

```bash
kubectl -n "$namespace" patch "$type" "$name" --type=merge -p '{}'
```

A refusal means resolving the cause and repeating the loop, with the `storedVersions` patches on hold. An object missed here can't be read or deleted after `v1alpha1` is gone. The all-clear is a run in which each line closes with `patched (no change)`.